"Widget layout" is an area of the directory checklist in the `build-mcp-app` skill (`mcp-server-dev` plugin). It applies to widgets, the interactive UI that an MCP app renders inline in chat, and it sets four requirements for submission to the Claude connector directory. Inline height must be at most 500px. Nested scroll containers are not allowed. Touch targets must be at least 44pt. Contrast must meet WCAG-AA in both themes, light and dark.